A solar installer is about to create an agent that books crew visits, and the operations lead wants to approve each booking from the very first session. Some sessions will also swap in their own tool setup for commercial jobs.

With Claude Managed Agents on Amazon Bedrock (beta), the approval settings for a new agent belong in the request that creates it. The permission policy that makes each call wait for a person is:

```json
{"type": "always_ask"}
```

It goes in the toolset's `default_config.permission_policy` (Java, PHP: `defaultConfig.permissionPolicy`; C#, Go: `DefaultConfig.PermissionPolicy`) and on each per-tool `configs` (C#, Go: `Configs`) entry that names another policy.

The commercial-job sessions need separate attention. A session that overrides the agent's tools replaces them, so its override must carry the same settings. A waiting call holds the session with no time limit until the client responds to the confirmation request or interrupts the session.